A sailing club's race-day helper is written in Python, and its developer expects the function list to grow. Before adding more, the developer wants to see `claude-opus-5-6` find a hidden function by itself.

Claude Platform's tool search tool needs only additions to `tools` in an ordinary `client.messages.create` call. One entry is the regex search tool. The others are normal definitions with `name`, `description` and `input_schema`, each adding `"defer_loading": True` so that it loads only once discovered:

```python
client = anthropic.Anthropic()

response = client.messages.create(
    model="claude-opus-5-6",
    max_tokens=2048,
    messages=[{"role": "user", "content": "What is the weather in Newport?"}],
    tools=[
        {"type": "tool_search_tool_regex_20251119", "name": "tool_search_tool_regex"},
        {
            "name": "get_weather",
            "description": "Get the weather at a specific location",
            "input_schema": {
                "type": "object",
                "properties": {"location": {"type": "string"}},
                "required": ["location"],
            },
            "defer_loading": True,
        },
    ],
)
```

The search tool is never deferred. Tool search works on Claude 4.5 and later models.